**Checkpoints and return paths in Agent Skill workflows**

Instructions for a complex operation in an Agent Skill (a package of instructions and files that Claude uses for a task) belong in clear, sequential steps. Explicit steps keep Claude from skipping critical validation. When a workflow is particularly complex, the author adds a checklist that Claude copies into its response and ticks off, which lets Claude and the developer both follow progress.

Anthropic's two example workflows also show what happens when a check fails. The PDF form filling checklist names a script or file on every line:

```
Task Progress:
- [ ] Step 1: Analyze the form (run analyze_form.py)
- [ ] Step 2: Create field mapping (edit fields.json)
- [ ] Step 3: Validate mapping (run validate_fields.py)
- [ ] Step 4: Fill the form (run fill_form.py)
- [ ] Step 5: Verify output (run verify_output.py)
```

Full commands appear in step sections beneath the list; Step 4, for instance, runs `python scripts/fill_form.py input.pdf fields.json output.pdf`. Two of the five steps are checks. Step 3 runs `python scripts/validate_fields.py fields.json` and holds the workflow until any validation errors are fixed. Step 5 runs `python scripts/verify_output.py output.pdf`, and a failure there returns to Step 2, where `fields.json` is edited.

The research synthesis workflow, headed `Research Progress:`, uses no code at all. Its steps are to read all source documents, identify key themes, cross-reference claims while noting which document supports each point, create a summary organized by theme, and verify citations. The final check is that every claim references the correct document, and incomplete citations lead back to Step 3, the cross-referencing step.

In both examples the return path points to a numbered step in the middle of the workflow rather than to the beginning.